`SessionStart` can fire more than once in a Claude Code session. At launch, its `mcp_tool` hooks (hooks that call a tool on an MCP server) are skipped because MCP servers aren't available to hooks yet. When the event fires again later, after `/clear` or a compaction, those hooks do run. Anything the session needs at launch should go in a `SessionStart` hook with `type: "command"` instead.